**Q: When does `/demand-received` point toward answering a demand on the substance? And what's the downside?**

That is Option A, the substantive response, in the `/demand-received` skill of Anthropic's claude-for-legal litigation-legal plugin. It fits when the sender's demand has merit or is at least debatable, on the reasoning that a reasoned reply protects the record. The cost is that the company commits itself to a position in writing. If counsel chooses this route, the next step is `/demand-intake`, with its fields pre-populated for a counter-response letter. Option A is one of four the skill defines for an inbound demand letter, alongside a holding letter, a settlement response, and ignore + preserve.